To keep a search result short, Anthropic's mcp-builder example server for MCP (Model Context Protocol) TypeScript SDK v2 returns fewer users. It applies `users.slice(0, Math.ceil(users.length / 2))` and renders again until the text fits or one user is left; `next_offset` then marks the first omitted user. The reply depends on the format. Markdown sends text alone, and an empty result there reads "No users match '${query}'. Try a shorter or different query." JSON sends both forms:

```typescript
return { content: [{ type: "text", text: result.text }], structuredContent: result.page };
```

The threshold that `example_search_users` checks is `CHARACTER_LIMIT = 25_000`.